Anthropic's prompt evaluations course, in the anthropics/courses GitHub repository, covers three ways of grading evals, the evaluations that measure prompt quality. Human-graded evals come in lesson 2 and are written with Anthropic's Workbench. Code-graded evals come in lesson 3. Model-graded evals come in lessons 8 and 9 and use promptfoo. Classification evals appear twice, first in lesson 4 and again with promptfoo in lesson 6.